Low-quality coupon sites keep showing up in the answers of a home-appliance comparison agent built on Claude Managed Agents. The developer strips those links out afterward, but the agent has already read the pages.

Since August 19, 2026, the sites that an agent's `web_search` and `web_fetch` tools can reach have been restrictable in configuration. The developer sets `blocked_domains` on the tool's entry in the `configs` array of `agent_toolset_20260401` to shut out the coupon sites. The alternative, `allowed_domains`, names the sites that the tool may reach. The setting goes on an individual tool's entry, so covering both searching and fetching means setting it on both entries.

Each `configs` entry was identified by its `name` and typed by an optional `type`. Existing requests that passed only `name`, `enabled`, and `permission_policy` continued to work.